**Sending too early on the Zoom Video SDK command channel**

Custom commands that never arrive in a Linux Zoom Video SDK session are attributed, in the Zoom plugin's troubleshooting notes, to sending before the command channel is connected. The channel is the SDK's route for custom messages between participants, and it reports readiness through a callback with a boolean argument. Sending should begin only after that argument comes back true. The callback to wait for is `onCommandChannelConnectResult`.

```cpp
if (isSuccess) {
    // NOW safe to send commands
}
```